Hannah is drafting features for a service that connects her greenhouse sensors to Claude. Her two favorite ideas are notifying Claude whenever a sensor reading changes and having the server ask Claude's model to generate text on its behalf. She also bookmarked a few proposals that the protocol still marks as drafts.

Those ideas rest on MCP (Model Context Protocol) features that Claude doesn't yet support. An MCP server built for Claude shouldn't have features that depend on any of these:

- Resource subscriptions
- Sampling
- Advanced or draft capabilities, apart from Skills over MCP and file transfers

Her change notifications would need resource subscriptions, and the server-requested text would need sampling, so both come off the plan. From her bookmarked drafts, only Skills over MCP and file transfers are exceptions. She can design around tools, prompts, and resources, which Claude supports.